Preprocessor Definitions, set under C/C++ → Preprocessor in Visual Studio, holds six entries in the project template from the Zoom plugin's Meeting SDK Windows reference. `_DEBUG` carries a condition: it is for the Debug configuration. The other entries have no such note, and the list closes with the `%(PreprocessorDefinitions)` macro.

```
WIN32
_DEBUG (for Debug config)
_CONSOLE
_UNICODE
UNICODE
%(PreprocessorDefinitions)
```